# Weingarten and Garrity flags compared in the internal-investigation skill

When a new matter is opened, the internal-investigation skill of the employment-legal plugin, in Anthropic's claude-for-legal GitHub repository, asks two questions about representation and employer status. Their purpose is to surface parallel legal frameworks that change interview procedure. A yes to either question raises a flag for legal research, named Weingarten in one case and Garrity in the other.

| | Weingarten flag | Garrity flag |
|---|---|---|
| What raises it | The respondent, the complainant or any anticipated witness is represented by a union or covered by a collective bargaining agreement | The company is a public employer (government entity, public university, state or municipal agency) or otherwise acts under color of state law |
| The skill's stated concern | Representational rights at investigatory interviews may apply | Compelled statements in public-sector investigations have special use-immunity consequences |
| What changes | The interview protocol | How interviews must be conducted and documented |
| Rules to research | The NLRA and state public-sector labor statutes | The 5th Amendment, the Garrity line of cases and any state analogs |

The triggers look at different things. Weingarten depends on the people involved, and a covered witness is enough even when neither the complainant nor the respondent is represented. Garrity depends on the status of the employer.

What follows is the same for both. The skill tells Claude to research the applicable rules before interviews are conducted, to cite primary sources and to verify currency, meaning that the authorities are still current. It ends with a direct instruction: "Do not interview until the protocol is adjusted."